Questions open the sequence, and civic application closes it: a lesson moves from compelling and supporting questions, through the concepts and tools of civics, economics, geography and history, to evaluating sources and using evidence, and ends at communicating conclusions and taking informed action. These four stages are how `references/social_studies.md` in anthropics/k12-teacher-skills lays out the C3 Framework inquiry arc, which the `k12-lesson-plan-creation` skill has its social studies lessons follow.